**Briefing: Claude in legal work at Thomson Reuters and Legora**

Anthropic's guide "Building effective AI agents" cites two legal deployments of Claude.

**Thomson Reuters CoCounsel.** Thomson Reuters powers CoCounsel with Claude in Amazon Bedrock. The product serves legal and tax professionals and brings them expertise from 3,000+ subject matter experts along with over 150 years of authoritative content. It processes complex contracts and tax documents, and expert validation is how the platform maintains accuracy. The time savings in the guide come from customers rather than from a measured study: they said they "can easily see it cutting the time in half, maybe even more," described CoCounsel's efficiency as "staggering," and said it frees professionals to "focus on higher-level, more strategic work."

**Legora.** Claude powers Legora's entire legal platform. On Legora's own proprietary large legal evaluation set, which covers complex tasks, the company achieved 18% higher performance. The guide attributes Claude Sonnet's gains to "consistency over large tasks and documents and accurately following complex instructions." Those qualities let Legora build flexible agentic workflows that adapt to different practice areas and client requirements, helping lawyers "review and research with precision, draft smarter, and collaborate seamlessly."

**Reading the evidence.** The CoCounsel account rests on customer statements about time and efficiency, together with the scale of Thomson Reuters' content and expert base. The Legora account rests on a score from an evaluation set that Legora owns.